**Why the quoting chain pauses after the model is drafted**

Hours on a quote are derived from what the estimator confirms, so the drafted model of the part has to be put in front of that person before any hour is worked out. Claude therefore halts once the model is built, announces the pause explicitly, and asks the estimator to confirm or correct the draft. The geometry estimate from the design step is always emitted as `draft` until then. In the Claude for Manufacturing plugin, this checkpoint is Gate 3, step 8 of the `rfq-to-quote` skill.